`Makefile.local` is the local configuration file of the Long-Horizon Coding Agent Demo (anthropics/riv2025-long-horizon-coding-agent-demo, archived). Deployment begins by copying it from the example file and setting AWS_PROFILE, AWS_REGION, VPC_ID and GITHUB_REPO. The next step, `make deploy-infra`, deploys the CDK infrastructure, which consists of ECR, S3 buckets, CloudFront and IAM roles.

```bash
cp Makefile.local.example Makefile.local
# Edit Makefile.local: set AWS_PROFILE, AWS_REGION, VPC_ID, GITHUB_REPO
make deploy-infra
```